For maintenance windows, a ski-rental chain's developer must decide what the trace-receiving server answers while it is offline. One idea is to bounce traffic to a standby server.

That choice would stop the export. When the Claude API delivers OpenTelemetry spans (records of model requests and tool uses) to a destination, meaning a registered OTLP endpoint, its next step depends on the status code:

| Endpoint's response | What the Claude API does |
| --- | --- |
| `408`, `429` or `5xx` | Retries later, a limited number of times |
| `3xx` redirect | Disables the destination |
| `400`, `406`, `415` or `422` to a gzip-compressed request | Resends the same spans right away without compression |

A `5xx` response suits the maintenance page, since it leads to later retries. Those retries are limited, so a long window can outlast them. A redirect is worse, because the API drops spans while a destination is disabled.